**Q: Can my script treat HTTP 200 from the Claude Enterprise sign-out endpoint as proof that every cleanup step finished?**

Not for two steps. A 200 from the beta Admin API request `POST /v1/organizations/users/{user_id}/sign_out` means that the sign-out completed, but it confirms neither of these:

- Clearing the record of browsers on which the person chose to skip Claude's two-step verification. Once that record is cleared, the next sign-in on those browsers asks for the second step again.
- Removing the push-notification registrations for the person's phones, desktop apps and browsers, which is what stops Claude from sending notifications to them.

The push removal runs asynchronously. It usually completes within a minute, though in rare cases it takes longer, so don't log either step as verified from the status code.